**Why `Forbidden` is not used when an MCP event type is removed or changed**

`Forbidden` is not the error a Model Context Protocol (MCP) server uses to end a subscription whose event type was removed or incompatibly changed in place. SEP-3415, the Events extension (Final, created 2026-10-05), gives the reason: the access of the principal, the identity the client is authorized as, has not changed. The server uses `NotFound` or `Unsupported` instead. The client SDK accordingly does not treat the termination as an authorization failure. It fetches `events/list` again and resubscribes against the current descriptor.